Clarify's plugin for Claude, a CRM (customer relationship management) integration in the Claude marketplace, lists four tools that concern custom objects and fields. The pair for custom objects is `create-custom-object` and `update-custom-object`. The pair for fields is `create-or-update-fields` and `delete-fields`. They appear in the same tool list as the plugin's record, lead, list, campaign and agent tools.